**Q: I've pulled a bunch of integration events from the compliance feed and many just say `"mcp"` as the type. That's not very helpful on its own. How do I work out which server the person actually hooked up?**

Look at two more fields on the same activity. In the Claude Compliance API feed (`GET /v1/compliance/activities`), when the integration is a remote MCP (Model Context Protocol) server, `mcp_server_id` holds that server's ID and `mcp_server_name` holds its display name. Both fields exist on `integration_user_connected` and on `integration_user_disconnected`, so you can identify the server whether it was being connected or disconnected. They are optional and nullable, and they describe remote MCP servers specifically, so don't rely on them for an `integration_type` such as "github" or "slack".